A lab technician, Mei, built a Claude Desktop extension that controls a bench instrument attached to her computer. Its logo is dark navy, which suits a pale background and is hard to see on a dark one. The fine lines also blur when the image is shrunk. She has considered settling for one bland gray compromise.

She doesn't have to. Her extension is an MCP Bundle (`.mcpb`), a zip archive of a local MCP server plus `manifest.json`, and a bundle can provide multiple icon variants for different sizes and for light and dark themes. Mei can draw a navy version, a lighter version and a simplified smaller one. The variant syntax and best practices are under icons in the MCPB Manifest Spec, found in the `modelcontextprotocol/mcpb` GitHub repository. Icons are PNG files with transparency, 256×256px at minimum and 512×512px recommended.